**Q:** An old tutorial has me running `go get github.com/anthropics/anthropic-sdk-go` and then looking for a separate package for Claude Managed Agents. Is there a second module I need to pull in?

**A:** One module covers it, and the path to use ends in `/v2`. The Anthropic Go SDK includes Managed Agents support, which you reach through the client's `Beta` namespace (for example `client.Beta.Agents`). Install it with:

```bash
go get github.com/anthropics/anthropic-sdk-go/v2
```

In your code, the root import provides the package named `anthropic`. Client options such as `option.WithAPIKey` come from the `option` subpackage under the same `/v2` path:

```go
import (
    "github.com/anthropics/anthropic-sdk-go/v2"
    "github.com/anthropics/anthropic-sdk-go/v2/option"
)
```